To add system instructions partway through a Claude conversation, the model must be one of thirteen. The Opus models are `claude-opus-5-6`, `claude-opus-5-5`, `claude-opus-5` and `claude-opus-4-8`. Sonnet offers `claude-sonnet-5-6` and `claude-sonnet-5-5`, and Haiku offers `claude-haiku-5-5`. Fable covers `claude-fable-5-2`, `claude-fable-5-1` and `claude-fable-5`, while Mythos covers `claude-mythos-5-2`, `claude-mythos-5-1` and `claude-mythos-5`. These models accept mid-conversation system messages, meaning `role: "system"` entries inside `messages`. On an unsupported model, either use the top-level `system` field or move to one of the thirteen.